# Reference: Platforms and Models for OpenTelemetry Tracing

OpenTelemetry (OTel) tracing lets the Claude API and the Anthropic SDK record Messages API requests, tool uses, and Managed Agents sessions for viewing in your current observability platform. SDK tracing comes from the Anthropic SDK, and API tracing comes from the Claude API.

## Platforms

The feature as a whole has stable status on seven platforms. API tracing, whether used alone or with SDK tracing, is supported on three of them.

| Platform | Feature status | API tracing |
| --- | --- | --- |
| Claude API | Stable | Yes |
| Amazon Bedrock | Stable | No |
| Amazon Bedrock (bedrock-runtime) | Stable | No |
| Claude Platform on AWS | Stable | Yes |
| Claude Models on Google Cloud (Anthropic managed) | Stable | Yes |
| Claude Models on Google Cloud (Google managed) | Stable | No |
| Microsoft Foundry | Stable | No |

A platform's stable status therefore doesn't mean that API tracing works there. Microsoft Foundry, for example, is stable for the feature but is outside the three API tracing platforms.

## Models

Twenty models are supported:

- **Fable:** `claude-fable-5-2`, `claude-fable-5-1`, `claude-fable-5`
- **Mythos:** `claude-mythos-5-2`, `claude-mythos-5-1`, `claude-mythos-5`, `claude-mythos-preview`
- **Opus:** `claude-opus-5-6`, `claude-opus-5-5`, `claude-opus-5`, `claude-opus-4-8`, `claude-opus-4-7`, `claude-opus-4-6`, `claude-opus-4-5-20251101`
- **Sonnet:** `claude-sonnet-5-6`, `claude-sonnet-5-5`, `claude-sonnet-5`, `claude-sonnet-4-6`
- **Haiku:** `claude-haiku-5-5`, `claude-haiku-4-5-20251001`